Mei teaches piano and switches between the browser at the studio and the Claude desktop app on her laptop at home. She set up reusable lesson-plan instructions once and now can't remember where that list lives in either place.

What she set up is a skill, a directory of instructions, scripts, and resources that Claude loads for a specific task. Skills are found, turned on, and used in claude.ai or the Claude desktop app. In the browser, her list is at https://claude.ai/customize/skills/yours. In the desktop app, she selects **Customize** in the sidebar and then **Skills**, or she selects **Plugins** if the sidebar shows that instead. Skills need **Code execution and file creation** to be on, because they run in Claude's code sandbox.